**Tests finish, Claude deploys, nobody said yes**

Claude tells the user that tests are running and ends its turn. When they finish, the application sends the outcome in a new `user` message with no other content, and Claude replies by calling a deploy tool. No person has approved that deploy, because the preceding message was written by the application. With async tools on the Claude Messages API, a message holding only late tool results never stands in for the user's consent to a risky call.